**Q: Weird one. Claude API returned 200, `content` was empty, and the call was billed. Bug?**

Look at `stop_reason`. If you use structured outputs (a JSON schema on the output or on a strict tool) with a model later than Claude 5.5, it may read `schema_enforcement_failed`. That stop reason normally isn't an error: the status code is 200, you're billed for the response, `content` can be empty, and the JSON can be cut short or absent.

What you receive changes in four places. Amazon Bedrock returns a 400 error or ends the stream with an error. Message threads can keep the response in the thread. Batch results give it the type `succeeded`. OpenAI SDK compatibility reports `finish_reason` as `length`.